Running `gcloud auth application-default login` on a Linux or macOS host leaves a credentials file on that machine. Claude Desktop on 3P (third-party) uses that remote file for Code sessions that connect to the host over SSH, provided that no service-account JSON path has been configured for Vertex. The setting that has to be empty for this fallback is "GCP credentials file path", the managed-configuration key `inferenceVertexCredentialsFile`.